The hill-climbing loop in the `/claude-api hillclimb` workflow improves a Claude-powered app against a fixed eval, which is a set of cases used to score the app. Each pass runs the eval, reads the failures, changes something in the codebase and then runs the eval again. The passes repeat until one of two things happens: the score stops moving, or the budget runs out.